**A response with thinking but no text**

Suppose a Messages API request that returned short answers on Claude Fable 5.1 now returns only a `thinking` block on Claude Fable 5.2, ending in `stop_reason: "max_tokens"`. The token limit was used up by reasoning before the answer began. This can happen when the old prompt told the model not to deliberate: Claude Fable 5.1 usually complies, while Claude Fable 5.2 keeps thinking at `medium` effort and higher. The parameter involved is `max_tokens`, which includes thinking tokens. Either increase it or reduce effort, the setting that governs thinking depth.